**How to handle an ad account with no connector (ad-manager skill, Small Business plugin)**

The ad-manager skill in Anthropic's Small Business plugin gives Claude guidance for owners whose ad platform is not linked through a connector, meaning a live connection between Claude and the ad account. In that case the work runs from a CSV file, a spreadsheet-style export that the owner downloads from the platform.

The skill lists "treating the CSV path as a downgrade" among its gotchas. Its reasoning is that most owners will not have an ad connector, so an export path that feels like an apology leaves the skill broken for the majority of the people who use it.

1. **Drop the apology.** The skill tells Claude not to respond like this:

```
I can't access your ad account, so I can only do a limited review.
```

2. **Frame the export as equivalent.** Claude is to say that there is no connector and that working from the export is the "same analysis either way."
3. **Ask for a specific file.** The owner exports the last 30 days from their ads platform as a CSV, broken down by campaign, and sends it.
4. **Return something the owner can carry out.** Claude sends back its read and the recommended changes, along with the exact clicks for making each one.

The skill's model response combines these steps:

```
No ad connector on this account, so we'll work from your export — same
analysis either way. In your ads platform: export the last 30 days as a CSV,
broken down by campaign. Send me that file and I'll have the read and the
recommended changes back to you, with the exact clicks to make each one.
```